**Q: Which Bubble MCP tools relate to creating an app and its interface? Exact names, please.**

The Bubble MCP, the beta connection that lets Claude build web and native mobile apps in a Bubble account, lists these among its tools in the Claude marketplace:

```
create_app
check_app_name
create_branch
create_element
create_mobile_view
create_color_token
create_font_token
assign_style
```

Going by their names, `create_app`, `check_app_name` and `create_branch` concern the app itself, `create_element` and `create_mobile_view` concern what appears on screen, and `create_color_token`, `create_font_token` and `assign_style` concern styling. The Bubble MCP has further tools beyond these eight, including ones for data, logic and API connections.